**Q: One of our groups has its own Claude Code managed settings. I'd like to look at them and then possibly remove them. How do I do both from TypeScript?**

Both operations are on the beta resource `client.beta.organization.claudeCode.managedSettings.rbacGroups` in the Anthropic TypeScript SDK, and both take the ID of the RBAC (role-based access control) group first.

```ts
const { rbacGroups } = client.beta.organization.claudeCode.managedSettings;

const settings = await rbacGroups.retrieve(rbacGroupID, { ...params });
const deleted = await rbacGroups.delete(rbacGroupID, { ...params });
```

`retrieve` sends GET /v1/organizations/claude_code/managed_settings/rbac_groups/{rbac_group_id} and returns `BetaClaudeCodeRBACGroupManagedSettings`. `delete` sends DELETE to the same path and returns a different type, `BetaDeletedClaudeCodeRBACGroupManagedSettings`. Here `params` stands for each call's request parameters.